**One event stream for the whole Claude Enterprise tenant?**

*Long-time SIEM engineer, first time with Claude. We have a parent organization plus linked organizations beneath it. What's the simplest credential for collecting everyone's activity events?*

Use a single Compliance Access Key that covers the parent organization and carries `read:compliance_activities`. With that combination, the Compliance API Activity Feed returns events for the parent and for all of its linked organizations.

If the pipeline only reads the feed, add no other scope. Coverage is set when the key is created: a new key covers one organization unless you create it at admin.claude.com, which is where parent-level keys are made under Centralized Management. Store the secret in a secrets manager rather than in the SIEM forwarder's configuration.